**Delete file and cloud session copies**

*Compliance API, Claude Enterprise. Does Delete file also clear the file from the chat's cloud session?*

It does not. A chat in the unified Claude experience can continue in a session in the cloud, and that session can hold its own copy of a file. The Delete file endpoint leaves that copy alone. To reach it, delete the chat itself, since deleting a chat also deletes the sessions that were started for it. The reach stops at one level, however: if one of those sessions started further sessions, the chat delete does not remove the further ones. Both delete calls need a Compliance Access Key with the `delete:compliance_user_data` scope.